`*googlecloud.Client` is the Go SDK type, in beta, for calling Claude Models on Google Cloud (Anthropic managed). It comes back from `googlecloud.NewClient` together with an error, so the call yields two values. Fetch the module with `go get github.com/anthropics/anthropic-sdk-go/v2`, then write:

```go
import "github.com/anthropics/anthropic-sdk-go/v2/googlecloud"

client, err := googlecloud.NewClient(ctx, googlecloud.ClientConfig{})
```

The arguments are `ctx` and a `googlecloud.ClientConfig`. All SDK imports in the project must use the same module path, or the code doesn't compile.